Once real users have a live product, real data is exposed and a failure has real consequences. Bootstrapped startups of every era, long before AI-native projects, have nonetheless often put security off until late in the build. Against that habit, Anthropic's Founder's Playbook sets a floor for releasing a minimum viable product (MVP) responsibly: a security review must be done before any user touches the app or solution.